Claude can handle routine sales prep in a repeatable way: the work can be saved as a skill, which is a saved set of instructions for one task, or run on a schedule. Typical examples are a brief for each call and a weekly pipeline summary, ready before the day starts. A scheduled task has its own approval mode, and a new one may be set to act without asking, so open it after creating it and check that mode.